"Do I have to log in on the cluster too?" asks a developer whose lost-and-found matcher for a train station is about to move from a workstation to GKE. It calls Claude Models on Google Cloud (Anthropic managed), the Claude API reached through a Google Cloud project.

The SDK client takes its token from Application Default Credentials (ADC), and the right ADC source depends on where the code runs. For local development, run:

```bash
gcloud auth application-default login
```

On Google Cloud, for example on GKE, Compute Engine, or Cloud Run, the client automatically uses the service account attached to the workload, so that interactive login isn't part of the deployment.

If authentication fails, check whether ADC is working:

```bash
gcloud auth application-default print-access-token
```

The gateway checks IAM permission separately, so a working token can still meet an HTTP 403.